A Python tool that writes birthday verses for a greeting card shop took the first item of each response and printed it. With Claude's reasoning now included in responses, the print step fails on a missing field.

A Claude API response holds a list of content blocks, each with a `type`. When the response includes thinking, the list starts with a `thinking` block, so `content[0]` has no `text` field. The reliable approach is to pick blocks by `type` and read the answer from the `text` blocks:

```python
verse = "".join(
    block.text for block in response.content if block.type == "text"
)
```

This Python code doesn't depend on position, so it works for responses that start with thinking and for responses that have no thinking block.